Restaurant menus go into a Claude-powered translation tool, and its developer has two questions after round 4. How did the tasting-menu case score on each metric? And has that case improved at all since tuning began?

Eval hill-climbing, the iterate-and-rescore loop run by `/claude-api hillclimb`, answers them from different files. `results.jsonl` holds each case's score on every metric. `trajectory/scores.tsv` shows how each case has moved across all prior rounds, which exposes a case that never budges.

Both files feed the analyzer, the subagent that reads transcripts and proposes the next change. It does not get them complete. The developer passes only the rows for train cases, the ones designated for study, together with the previous round's train-split trace files. Rows for the held-out test cases stay out of the analyzer's input.